Context editing saved no money in either of Anthropic's issue-triage runs, measured on an earlier Claude model without preserved thinking. The feature clears stale tool results from the context, yet it raised the cost of the short run by 73% and left the long run's cost unchanged. Every clear costs a cache write. If you use context editing on the Claude API, clear in a few large batches.